**The `user` message as the substitute for anti-refusal prefills**

The `user` message is where a request should be made clear when the concern is an unnecessary refusal. Developers previously supplied a prefill, a partial assistant message for Claude to continue, to steer around such refusals. That route returns a 400 error in the last assistant turn on Claude 4.6 and later models and Claude Mythos Preview. These models are much better at refusing appropriately, so clear prompting in the `user` message, without any prefill, should be sufficient.